A person's confirmation comes before any save of the floor layout in Anthropic's claude-for-manufacturing plugin. Once that person has confirmed the machine matches and typed a name or role, the layout can be written, and one run alone does the writing. Every other run reads the layout and leaves it unchanged. Under the contract `floor-layout.md`, that single writer is the setup turn of the `daily-production-report` skill.